**Pairing session: getting a Deno script past the office proxy**

Mira and Tomas are adapting a script that calls the Claude API through the Anthropic TypeScript SDK. Their local proxy listens on port 8888.

**Tomas:** The Bun version has `fetchOptions: { proxy: "http://localhost:8888" }`. Can I paste that line into the Deno file?

**Mira:** No. The SDK always takes proxy settings through `fetchOptions`, but each runtime has its own key. Bun accepts the URL directly under `proxy`. Deno wants an HTTP client object under `client`.

**Tomas:** Where does that object come from?

**Mira:** From `Deno.createHttpClient`. The URL goes one level down, in `proxy.url`. Note the `npm:` prefix on the import too.

```typescript
import Anthropic from "npm:@anthropic-ai/sdk";

const httpClient = Deno.createHttpClient({ proxy: { url: "http://localhost:8888" } });
const client = new Anthropic({
  fetchOptions: {
    client: httpClient
  }
});
```

**Tomas:** And if someone runs it on Node.js later?

**Mira:** That's a third key, `dispatcher`, and its value is a `ProxyAgent` from `undici` 7. The version matters on Node.js 22 and 24, where the `undici` 8 agent doesn't work with the built-in `fetch`.

**Tomas:** I had assumed we'd need to write our own `fetch` for all this.

**Mira:** A proxy only needs options. By default the SDK requires a global `fetch` to exist, and we're keeping that one. If we ever did want a different implementation, say `import fetch from "my-fetch"`, we could either set `globalThis.fetch = fetch` or build the client with `new Anthropic({ fetch })`.